A graduate student is collecting publication details from dozens of journal pages. Clicking Allow for every step is wearing her out, but she doesn't want Claude running loose on unfamiliar sites with nothing watching it.

The fit is "Automatically approve" (Auto), a permission mode of Claude in Chrome, which is available on paid plans. She selects it from the drop-down menu on the chat input in the extension side panel or in Claude Desktop; in the Cowork side panel it is the default. Claude keeps working without asking about every step. It reviews each action for safety, such as checking for data exfiltration or prompt injection, and automatically blocks anything it determines to be unsafe.

She'll see fewer prompts than in "Manually approve," while the safety checks still run in the background. No defense is perfect, so consequential work still deserves her review.